Who can act in an Anthropic organization, both people and service accounts, is visible to someone who reads the record that Terraform keeps of its organization resources. The reader would find no secrets among those resources. The record in question is Terraform state, which Terraform fills in plain text when you manage an organization with the beta Anthropic Terraform provider.